Can someone read your MCP requests after stealing a single tunnel credential, the one that authenticates the tunnel client? In a Claude Enterprise MCP tunnel the answer is no, provided that credential is all they have, since the TLS session encrypts requests from Anthropic to your proxy. They can still redirect the requests to a tunnel client of their own, where the requests can fail. The credential in question is the connect token.